**Why an agent session keeps running after Google Cloud access is revoked**

Suppose an administrator removes a service account's Google Cloud access while an agent session created by that account is in progress. The session doesn't stop. The reason is timing: the access check happens at the creation of a session or deployment, and it isn't repeated while either one runs. This is the behavior of Claude Managed Agents when used through Claude Models on Google Cloud (Anthropic managed), the offering in which Anthropic runs the Claude API.